Preparing a rollout timeline for a quarterly review, a program manager at a retail chain wants the date each Slack workspace was set up in Claude Tag. She worries that later edits to settings have overwritten those dates.

They have not. The Anthropic Terraform provider (public beta) exposes the date through the `anthropic_beta_claude_tag_slack_workspaces` data source: each entry in `items` has a read-only string, `created_at`, holding the time the workspace was set up. It records that time by whichever route the setup happened.

The value does not change for as long as the workspace's `id` does not. That `id`, which starts with `slws_`, stays the same while the workspace is set up, and a workspace that is removed and set up again gets a new one. Her timeline can rely on `created_at` staying fixed only within the life of one `id`.